An architect juggles several buildings at once, each with its own directory on her computer and its own naming habits. Background that helps with the library renovation is irrelevant to the apartment block, so she wants context that follows the project.

Claude Cowork's folder instructions do this. They live in the Customize panel in Claude desktop, and they add project-specific context whenever she selects a local folder. That sets them apart from global instructions, which are standing instructions that apply to every Claude Cowork session. She is not the only one who can change folder instructions: Claude can also update them on its own during a session as it learns more about how she works, so their text may grow beyond what she wrote.